# Choosing a no-click sign-in switch for a managed MCP server in Claude Desktop

A managed MCP server is a server that an administrator adds to Claude Desktop for the organization, for example on the **Connectors** page of the Enterprise Admin Console. A user normally clicks **Add** or **Connect** and signs in through the browser. Claude Desktop 20.10192.0 or later can do that sign-in without the click. Work through these questions to choose a setup.

**Is the server eligible?** Its **OAuth** setting must be **Bring your own client**. Versions of Claude Desktop before 20.10192.0 ignore both keys described below, so their users keep signing in with a click.

**Which switch fits?** The server's OAuth settings have two, and both start out off.

| Situation | Switch | Key |
| - | - | - |
| The identity provider can sign a user in on a Windows device with no prompt | **Auto-connect** | `oauth.autoConnect` |
| The identity provider and the server's authorization server both support MCP's Enterprise-Managed Authorization | **Auto-connect with your identity provider** | `oauth.enterpriseManaged` |

**Which devices do people use?** **Auto-connect** relies on the user's Windows account. On macOS and Linux it removes no click.

**Is the provider Microsoft Entra ID?** For **Auto-connect**, enter the tenant's ID in **Tenant ID** and set **Sign-in flow** to the OS identity broker. Claude Desktop then uses the work account that the user added to Windows.

**Does the provider offer Cross App Access?** That is Okta's name for Enterprise-Managed Authorization. With **Auto-connect with your identity provider**, the provider at which the user signs in to Claude Desktop issues a signed statement of who the user is. Claude Desktop trades that statement for an access token at the server's authorization server, and every access token takes a new statement.